A skill's `assets/` directory contains files that are not meant to be loaded into context but are used within the output Claude produces, according to the skill-development skill in Anthropic's plugin-dev toolkit for Claude Code plugins. Its listed use cases are templates, images, icons, boilerplate code, fonts and sample documents that get copied or modified. The guidance names two benefits: output resources are separated from documentation, and Claude can use the files without loading them into context.